**Q: I've written drug protocols for years and am now drafting one with no Investigator's Brochure. How does the template in the anthropics/healthcare clinical-trial-protocol skill define an "unexpected" event, with and without one?**

The template in Anthropic's anthropics/healthcare GitHub repository covers both cases. An adverse event or suspected adverse reaction is "unexpected" if it is not listed in the Investigator's Brochure (IB), package insert or device labeling, or if it is not listed at the specificity or severity that has been observed. When an IB is not required or not available, the comparison shifts to the protocol: the event is unexpected if it is not consistent with the risk information described in the protocol, as amended.